The weights 66, 129 and 25 produce Y; -38, -74 and 112 produce U; and 112, -94 and -18 produce V, always applied to red, green and blue in that order. These are the BT.601 integer coefficients with which the Send Raw Video example, in the partner-built Zoom plugin's Windows Video SDK skill (anthropics/knowledge-work-plugins), turns RGB pixels into the YUV format that custom video frames require. They appear in its `RGBToYUV420` function:

```cpp
// RGB to YUV conversion (BT.601)
int Y = ((66 * R + 129 * G + 25 * B + 128) >> 8) + 16;
int U = ((-38 * R - 74 * G + 112 * B + 128) >> 8) + 128;
int V = ((112 * R - 94 * G - 18 * B + 128) >> 8) + 128;
```